**Getting file contents back into the conversation**

Claude has asked to `view` a file through the text editor tool (`str_replace_based_edit_tool`), and the next move belongs to the application. It opens the file itself and sends another Claude Messages API request. That request again includes the `tools` definition, the user's first prompt and the assistant turn in which Claude made the call. A new `user` message at the end supplies the file text. Matching is done by identifier: `tool_use_id` takes the same value as the `id` of Claude's `tool_use` block. The block holding both the text and that identifier is a `tool_result`.